Price escalation is the second category in the SaaS overlay of saas-msa-review, a skill in the commercial-legal plugin of Anthropic's claude-for-legal repository. Claude checks three elements against the team's recorded playbook positions. The first is the annual escalator, such as a fixed %, CPI or uncapped. The second is usage overage pricing, which may follow a published rate card, carry a premium rate or be unspecified. The third is the scope of "fees": subscription only, versus broadly defined "additional services".